Priya Nandakumar, a partner at a boutique firm, likes the substance of the case memos she gets from Claude but spends an hour afterward changing fonts, tightening gaps between paragraphs and toning down colors. She wants something that she can forward to co-counsel without the cleanup.

The fix belongs in the prompt. A request to Claude for a legal memo can specify visual styling along with the content, and it can tell Claude not to use its default look. Priya adds lines such as these when she asks for a memo on her discovery documents:

"Use formatting suitable for sharing with co-counsel. Opt for elevated, elegant typography, tight spacing, and muted color instead of using your default styling."

Naming the audience and the style together gives Claude direction on how the finished legal analysis document should appear.